A team lead at a game studio wants to check the Claude spending caps of just two artists. Kwame, the developer helping her, first tried joining both IDs with a comma in one query parameter and isn't sure that's the expected format.

The Claude Enterprise Admin API, in public beta for Enterprise plans with usage credits enabled, serializes list parameters with bracket notation. The parameter name, followed by `[]`, is repeated once for each value:

```
user_ids[]=user_01AbCdEfGh&user_ids[]=user_01JkLmNoPq
```

For the two artists, that means writing `user_ids[]=` twice, each time with one member's ID, joined by `&`. A third artist would add a third `user_ids[]=` pair. The same pattern applies to the API's other list parameters, such as `status[]` and `actor_ids[]`.